Page 1 of the final report from Anthropic's initiating-coverage skill shows how the stock has moved relative to a market index, drawn as a line chart covering 12-24 months. Among the required charts that Task 4 (Chart Generation) of this equity-research plugin skill produces, it alone fills the Investment Summary group. Its name is Stock Price Performance, and its number in the list is chart_01.